The kiosk team at a car-rental company has its own Claude Console organization, linked beneath the company's Claude Enterprise parent organization. Its developer wants organization events for a status page and has clicked through every Console menu looking for a switch.

For the Compliance API, which provides those events, a linked Console organization's path depends on Enterprise Frontier Safeguards (EFS).

Without EFS, Claude Console has nothing to turn on. The developer asks whoever manages the parent organization to enable the Compliance API, which then cascades to linked organizations, or contacts the account team.

With the EFS and Enterprise Data Controls terms accepted, the Compliance API is already on, because accepting those terms turns it on for the organization. Such a linked Console organization skips the standard setup steps. The developer's first move is to find out whether the kiosk organization accepted the terms.